While the user has still to approve a Zoom app on their phone or computer, the device's token request comes back as an error, and the right response is to try again after the same interval without changing it. The Zoom plugin's OAuth flows guide (anthropics/knowledge-work-plugins) pulls the code out of the failed response and calls `setTimeout(poll, currentInterval)` to repeat the request. In Zoom's Device Authorization Flow, the code that signals this waiting state is `authorization_pending`, and the example extracts it like so:

```javascript
const errorCode = error.response?.data?.error;
```